`error.details.error_code` sits in the response body of a request that the Claude Platform Admin API refused, and it is what to look for when diagnosing customer-owned storage setup (Enterprise Frontier Safeguards, beta). The `ant` CLI prints the whole body. In the Python, TypeScript, C#, Go, Java, PHP and Ruby SDKs, the call fails with an error whose text holds that whole body. Rust is the exception: its error text doesn't include the body, so you call `error_code()` on the API error.